Sending the beta header `structured-outputs-2025-11-13` with a request to Claude Opus 4.1 or Claude Sonnet 4.5 turned on guaranteed schema conformance as of November 14, 2025. A developer who needed structured data back used JSON outputs, and one who needed validated tool inputs used strict tool use. Both belonged to the structured outputs beta. The header became unnecessary on the Claude API for Claude Sonnet 4.5, Claude Opus 4.5, and Claude Haiku 4.5 on January 29, 2026.